Halfway through a thesis chapter, a doctoral student called Arjun got no answers from Claude in his desktop research app, only a message telling him to update. He asked his department's administrator to switch the requirement off until his deadline had passed.

The administrator had no such switch. Anthropic may set a minimum supported version of the Claude Science desktop app, and admins don't configure this floor. When a member's installed version falls below it, the app tells the member to update Claude Science, and Claude doesn't reply until the member updates. Installing the update was Arjun's way to get replies again. That applied while the standalone app was open: access ended on December 16, 2026 (January 8, 2027 for Enterprise), the app is no longer offered for download, and Claude Science is now in Claude.